A security-minded reviewer reads a patch that makes the `ant` CLI send a secret token in a new HTTP request header. She asks herself whether a user who turns on diagnostic logging would see that secret in the output.

They would, unless one list is updated. The CLI's `--debug` flag logs a request header in full when the header is not in `sensitiveHeaders`, which lives in `internal/debugmiddleware`. For that reason, the repository-specific rules in `REVIEW.md` of anthropics/anthropic-cli tell reviewers to report as Important any new request header that carries a credential and is missing from `sensitiveHeaders`.

She checks the patch, finds that `internal/debugmiddleware` is untouched, and reports the issue. The fix is for the author to add the new header to `sensitiveHeaders`.